A home-repair assistant visits appliance makers' support sites. On a single visit it may need to learn the page layout, locate the manual download link, and read a long troubleshooting guide. The developer was doing all three from screenshots.

The browser use tool (`browser_toolset_20260801`) gives Claude three member tools that return a page as text, and the application implements them against its own browser:

- `read_page` returns the accessibility tree, with a reference on each element. It suits learning the layout.
- `find` returns the elements matching a natural-language description, such as the download link.
- `get_page_text` returns the visible text as plain text and prioritizes the main article content.

That priority makes `get_page_text` the right choice for the guide, and for articles, documentation and other text-heavy pages in general. Whatever these members return comes from the page, so treat it as untrusted input.